A spreadsheet exporter for a running club writes extra fields from Claude API responses into cells, and each cell needs a label for the kind of data inside. The current Java code turns every value into text and guesses: digits mean a number, "true" means a flag. The guess fails on a string that happens to hold digits.

The Anthropic Java SDK can branch on the real JSON type. Pass a `JsonValue.Visitor` to `accept(...)` on the `JsonValue`, the SDK's class for a JSON value. The visitor's methods include `visitNull()`, `visitBoolean(boolean value)`, `visitNumber(Number value)`, `visitString`, `visitArray`, `visitObject` and `visitMissing`.

```java
String label = jsonValue.accept(new JsonValue.Visitor<>() {
    @Override
    public String visitBoolean(boolean value) {
        return "flag";
    }

    @Override
    public String visitNumber(Number value) {
        return "number";
    }
});
```

Unimplemented methods delegate to `visitDefault`, which throws unless it is overridden.